VS Code users whose `~/.claude/CLAUDE.md` had stopped loading in Claude Code started getting an explanation on December 16, 2026. Version 2.1.349 introduced a one-time notice, so it did not repeat after it was first displayed. It covered one specific cause of the file not loading, namely that `CLAUDE_CONFIG_DIR` was set.